The social-content-engine skill in Anthropic's Small Business plugin creates a HubSpot campaign with this request:

```
POST /marketing/v3/campaigns
{
  "name": "Summer Sale 2026 — Social",
  "startDate": "2026-06-01",
  "endDate":   "2026-06-30",
  "currencyCode": "<Currency from the Business context block, e.g. AUD>",
  "utm": {
    "source": "social",
    "medium": "owned",
    "campaign": "summer-sale-2026"
  }
}
```

The value of `currencyCode` comes from the Business context block. HubSpot answers with `{ "id": "<campaign_id>", ... }`, and Claude is told to save that `id` so that social posts can be associated with the campaign.